# Decision Guide: Is "AI Fluency: Framework and foundations" the Right Course?

Claude Academy offers "AI Fluency: Framework and foundations" as an open online course. It teaches effective, efficient, ethical, and safe collaboration with AI by way of the 4D framework, whose four parts are Delegation, Description, Discernment, and Diligence. The situations below help decide whether it fits.

**You are new to AI, or you already use it heavily.** Either starting point is within the intended audience. The stated goal is to make AI Fluency useful and accessible to everyone, no matter how much AI expertise they have.

**You want a collection of clever prompts.** The course aims further than that. Foundational prompting techniques are included, but the intent is to help people work with AI effectively and responsibly, beyond just "cool prompts."

**You want to understand the technology.** One learning outcome is the ability to describe how generative AI and large language models work, covering their key capabilities and their limitations.

**You want vocabulary for the ways people use AI.** Learners come away able to tell apart three ways of engaging with AI, named Automation, Augmentation, and Agency.

**You have limited time.** The course is listed at 4 hours and has 1 quiz.

**You want something to show for finishing.** Once the course is complete, you have the opportunity to take a final assessment and earn a completion badge.